**If Auto-pause kicks in on self-hosted Claude Managed Agents, does it only touch the session that risk detection flagged?**

No, the pause applies to the whole agent. When risk detection's **Auto-pause** pauses an agent, three things happen:

1. Every running session of that agent stops.
2. New sessions are blocked.
3. The sandboxes of all of the agent's sessions end.

The third effect outlasts the pause. An administrator can click **Resume** on the agent's page, but resuming doesn't bring those sandboxes back, including the ones that belonged to sessions that had nothing to do with the finding. Weigh that before you confirm the setting.